**`handler.notify` in the MCP TypeScript SDK v2**

`handler.notify.toolsChanged()` and `handler.notify.resourcesChanged()` publish changes from a server served behind `createMcpHandler`, the function in v2 of the MCP TypeScript SDK that returns a web-standard handler for Streamable HTTP. They replace the handles returned by `registerTool` and similar calls in this setup, because every request behind `createMcpHandler` has its own server instance.

```typescript
const handler = createMcpHandler(createServer);
handler.notify.toolsChanged();
handler.notify.resourcesChanged();
```

The Node/TypeScript SDK v2 guide of the mcp-builder skill, in Anthropic's anthropics/skills repository, says to send notifications only when the server's capabilities actually change.